Two short fields at the top of a login token puzzle a developer who is building a beekeeping logbook. She prints the header of the token that arrives when a user logs in with a Claude account and sees something of this form:

```json
{ "alg": "ES256", "kid": "..." }
```

This is the header of an ID token from Sign in with Claude, which is in beta. The `alg` field names the algorithm that Anthropic signed the token with, either ES256 or RS256. The `kid` field names the key that signed it. Both feed the signature check. She compares `alg` with the **ID token signing algorithm** on her app's **Settings** tab in the Claude Console, and she uses `kid` together with `alg` to select the matching key from the `jwks_uri` in the discovery document.